A finance team lead has been asked to get his group using AI, and he worries that people will try it for a week and drift away. He needs to choose a first project that lasts. Kate Hostetler, Senior Product Marketing Manager at Miro, told Anthropic in a Q&A about Claude Cowork what she has seen teams at Miro get right: "starting with a real problem, usually the repetitive one that eats their day." Her reason is practical. That kind of problem is where the payoff is obvious and where adoption sticks. For the finance lead, following her observation means asking colleagues which repeated chore consumes most of their day and pointing Claude Cowork, Anthropic's tool for autonomous non-technical knowledge work, at that chore first.